An aquarium has a Claude Platform workspace for its exhibit-label project. A volunteer coder wants a credential in her own name that works only there, and the project manager isn't sure whether the admin must be involved.

What she wants is a personal Developer API key scoped to one workspace. These people can create one in the Claude Console:

- a Workspace Developer, Workspace Limited Developer, or Workspace Admin in that workspace
- an organization developer who is a member of that workspace
- an organization admin, because organization admins have the Workspace Admin role in every workspace

If the volunteer holds any of the three workspace roles in the exhibit workspace, she can make the key herself. She chooses herself under **Linked account** and sets **Scope** to that workspace. The same role in a different workspace doesn't count. An organization admin can also turn key creation off.